**Continue request on a Claude message thread returns 400. I already set `system` and `tools` to null. What else does it want?**

The `null` values are enough to cause that 400. On a message thread (beta, Messages API), a continue request, meaning one with `"type": "continue"` in its `thread` field, must not contain `system` or `tools` at all. Sending either key is rejected even when the value is `null`.

Both fields belong only on the create request that starts the thread. Remove the keys from the continue body entirely, and check whether your JSON serializer writes unset fields as `null`. If you actually want a different system prompt or tool set, start a new thread by sending the full conversation in a create request with the new values.